Long-horizon agent loops, complex coding, and multistep tool use all involve chains of reasoning and moments of reflection on tool output, which is where Claude's thinking helps most. For these agentic workloads, let the model choose whether a step needs thought and how much to spend on it. The Claude API feature that does this is adaptive thinking, set with `thinking: {type: "adaptive"}`. Claude Mythos Preview supports it, as do Claude 4.6 and later models.